**`retrieve` for Safety Case items in the Python SDK**

`retrieve` on `client.beta.compliance.review.items` reads a single flagged message through the Safety Cases API (beta). Its argument is an `item_id` taken from the Safety Case's `transcripts` list, and `to_json()` turns the result into JSON for printing.

```python
import anthropic

client = anthropic.Anthropic()

item = client.beta.compliance.review.items.retrieve("msg_01XFDUDYJgAACzvnptvVoYEL")

print(item.to_json())
```

On Claude Platform, the Anthropic Python SDK gets the `flagged_messages:read` token from your CLI sign-in or federation settings, so the client is created with no key argument.